**Seeing `! messages[i] re-sent with a different set of thinking blocks`. What should I grep for?**

`prefix_diff.py`, the script that compares two Claude API requests, prints that line when the thinking blocks replayed in a message no longer match what was sent before. It goes with the preserved-thinking chain check kinds `predecessor_missing` and `predecessor_reordered`. There are four usual suspects:

- filters on `type == "thinking"`
- serializers that discard unknown block types or skip empty `thinking` blocks
- a hand-rolled stream parser that loses the `signature_delta`
- strip-and-retry logic that keeps no record of what it removed

After the fix, the replayed blocks should form a contiguous window of the originals, and any forced strip should be deterministic and recorded.